**Q: I'm skeptical of AI code review. Does Anthropic have any numbers showing that its automated reviewers find real problems?**

Two figures appear in Jason Clinton's July 21, 2026 article "How Anthropic secures its AI-native software development lifecycle." First, the share of Anthropic pull requests (PRs) that get substantive review comments grew from 16% to 54%. Clinton, Anthropic's Deputy CISO, says this growth came as the team gained confidence in the findings by requiring review agents to write a proof that each finding is valid.

The second figure looks backward at incidents. Anthropic determined that approximately a third of the bugs behind past claude.ai incidents would have been caught by the automated processes it has since implemented. Both numbers are Anthropic's own, as Clinton reports them.